Because a host in a Zoom Video SDK for Web session can turn chat off or restrict it to public messages, a chat UI needs to check privileges. The partner-built Zoom plugin in anthropics/knowledge-work-plugins shows this in React. With chat off, the input, Send button and receiver dropdown are all disabled and a notice appears:

```typescript
{isDisabled && (
  <div className="chat-disabled-notice">
    Chat has been disabled by the host
  </div>
)}
```

Here `isDisabled` is `privilege === ChatPrivilege.NoOne`. The public-only case also locks the receiver dropdown, and it corresponds to `ChatPrivilege.EveryonePublicly`.